The `anthropic_beta_organization_webhooks` data source in the Anthropic Terraform provider (public beta) takes three arguments, and all of them are optional. `betas` is a List of String holding extra values for the `anthropic-beta` header. `max_items` is a Number that caps how many webhook endpoints are fetched. `order` is a String that sets the sort direction by `created_at`. Two of them set together inside the data source's block look like this:

```hcl
max_items = 10
order     = "asc"
```